# Design note: a role report for service accounts in Claude API workspaces

**Goal.** Produce a table that shows, per workspace, each member service account and the role it holds.

**Data source.** The Claude API's List Service Account Workspace Members endpoint, `GET /v1/organizations/workspaces/{workspace_id}/service_accounts`, called once per workspace with that workspace's ID as `workspace_id`, and again for any further pages. Authentication is an OAuth access token with the `org:admin` scope, since Admin API keys do not work for this call.

**Columns.** A sample membership entry shows what is available:

```json
{
  "created_by_actor_id": "created_by_actor_id",
  "implicit": true,
  "service_account_id": "service_account_id",
  "type": "service_account_workspace_member",
  "workspace_id": "workspace_id",
  "workspace_role": "workspace_admin"
}
```

The report takes `workspace_id`, `service_account_id` and `workspace_role`. No second lookup is needed for the role, because each entry includes it, with `workspace_admin` as one example value. The other sample fields, `created_by_actor_id`, `implicit` and `type`, are kept in the raw export only.

**Known gaps, to be printed in the report's footer.**

- Archived service accounts will have no rows, because the endpoint omits their memberships.
- The implicit default-workspace membership is not included in what the endpoint lists, so it produces no row either.

**Archived workspaces.** The job must not send these to the listing endpoint, which answers 400 for a workspace that has been archived. When someone wants to audit memberships of such a workspace, the job switches to `GET /service_accounts/{id}/workspaces`, which is addressed by service account instead of by workspace.